**Q: Admin here. A team asked me to enable the million-token context for their model in Claude Desktop. I've been through the Claude for Government admin portal and can't locate the switch. What am I missing?**

There is no such switch in the admin portal. Anthropic decides, model by model, whether a model offers the 1M context window, which lets Claude keep about one million tokens of a conversation in view at once.

Your control is over which models members get, through the **Allowed models** of their seat tier. If the tier allows a model that offers 1M, new conversations and tasks on it use the larger window. Before Claude Desktop 2.31226.0 such a model is listed twice, so members should select the entry marked **1M context window**, or **1M** in Code.